Someone who needs Claude Code to work on a repository that is not checked out on their computer, or who wants to offload a task, is served by the Cloud execution environment. An execution environment is the machine where Claude edits files and runs commands, and in this case that machine is either an Anthropic-managed VM or a self-hosted environment run by the person's own organization.